# Review: a proposal for a monthly-close plugin in Claude Cowork

**The proposal.** A CFO's office has found no existing Claude Cowork plugin that fits its monthly close. It proposes to build its own plugin, a packaged set of skills for that job, with every step covered on day one.

**On building at all.** The reason is sound. A workflow that fits no existing plugin is the case for building one, and the team does so by working with Cowork. Cowork bundles the skills the workflow needs, brings in any connectors it depends on, and packages the plugin so that it installs easily into the team's instance of Cowork.

**On the shape.** A monthly close has many sequential steps, which makes it an end-to-end process. In this shape, each step has its own skill, and the skills are packaged together so that the whole process runs as one. A sensible split is:

1. A skill for pulling the actuals
2. A skill for building the variance table
3. A skill for drafting the board memo

Anyone on the team who installs the finished plugin gets the entire process the way the office does it.

**On the pace.** Covering everything on day one differs from what most teams do, which is to start small. They write one skill for the most repetitive task and then add another. The office could identify whichever of the three steps is most repetitive and begin there.

**On sharing.** By the time a plugin has three or four skills and the connectors that matter, it is worth sharing. The three skills above, with their connectors, would meet that mark.